The settings page of a bookkeeping app shows a "connected" badge beside each service a customer has linked. To keep the badges accurate, the backend lists every customer's stored logins every few minutes and compares the results.

With Claude Managed Agents (beta), the app can be notified instead. Stored logins are credentials, grouped per end user in a vault, and lifecycle changes to both are available as webhooks. Subscribe to these events:

| Event | Meaning |
| --- | --- |
| `vault.archived` | A vault was archived. |
| `vault.deleted` | A vault was deleted. |
| `vault_credential.archived` | A credential was archived. |
| `vault_credential.deleted` | A credential was deleted. |
| `vault_credential.refresh_failed` | An `mcp_oauth` credential cannot be refreshed. |

An `mcp_oauth` credential is an OAuth login for an MCP server. The app can clear a badge on an archive or delete event and investigate on a refresh failure. These five events are not the complete list of webhooks.